**Release Briefing: Versions and State in a Zoom Video SDK Web App**

This briefing is for a team about to ship an update to an app built on the Zoom Video SDK for Web. It draws on the Video SDK Web preflight runbook in the Zoom plugin for Claude. That runbook describes itself as a recommended operational convention and not a required skill file; `SKILL.md` is the skill's entrypoint.

**Version risk.** The runbook raises versions in three places. It warns that SDK and API names can drift by version, and it asks that current names be validated against the docs before release. It says SDK version compatibility should be re-checked before deployment updates. Its decision tree, a short list that links symptoms to causes, attributes inconsistent behavior after an update to a version mismatch between the wrapper and the native SDK.

**State handling to review.** The runbook wants participant state keyed by user/session IDs. For video, audio and share streams, the app reconciles the transitions between subscribing and unsubscribing. A reconnect or a change of device counts as a first-class state transition.

**Other symptoms to recognize.** Two more branches complete the decision tree. If media state gets stuck, the runbook points to a problem with listener binding or order, or to a permission or device problem. If a join fails right away, it points to a token that is invalid or has expired, or to a mismatch in the session fields.